The `ant` CLI, the official command-line tool for the Claude Platform, has two installation methods. Homebrew users install it from the `anthropics/tap` tap:

```sh
brew install anthropics/tap/ant
```

The alternative is Go, which must be version 1.22 or later. This command installs the latest `ant`, and the module path includes the `v2` segment:

```sh
go install 'github.com/anthropics/anthropic-cli/v2/cmd/ant@latest'
```